Stripe's developer infrastructure team gave engineers a mental model for AI assistants such as Claude Code. As quoted in Anthropic's customer case study, an assistant is a "new, capable engineer that knows all the programming languages but lacks business context, doesn't understand your codebase, and doesn't know the Stripe way of doing things." The framing changed how engineers prompted: they learned to provide context by pointing to documentation, showing example code and explaining architectural patterns.